**Q: Our Claude Code self-hosted runner logged `memory is running out`. What triggers that, and can I alert on it?**

The runner writes that line when `claude_code_self_hosted_runner_memory_available_bytes` drops below 10% of `claude_code_self_hosted_runner_memory_limit_bytes`. The first metric is the approximate memory left before the kernel kills processes, reported on Linux with Claude Code v2.1.347 or later. The second is the memory limit of the runner's container or machine. The same condition as a Prometheus expression:

```promql
claude_code_self_hosted_runner_memory_available_bytes
  < 0.1 * claude_code_self_hosted_runner_memory_limit_bytes
```

To fix it, either lower the runner's `--capacity` or add memory. This applies to runners in self-hosted environments, which are in public beta on Team and Enterprise plans.